A startup's coding agent, built on Claude, opens with a dated prompt: write a plan file, re-read after every edit, run the full test suite after every change. The lead engineer expects that deleting these rituals will shrink the bill substantially, since each one seems to add turns.

One measured case had an opener with these same three rituals. The point prediction for the cleaned prompt was a cost cut of about 32%. Cleanup saved nothing: both cleanup cells (tested configurations) landed above the ceilings of their pre-registered 80% cost intervals, the ranges written down before the runs.

The engineer can still try the cleanup as part of an eval-driven cost-reduction search, on a frozen model. She should record the predicted cost interval and a cost bar first, then measure on her own eval, and leave the saving out of any budget until the run confirms it.